The Ubersuggest plugin for Claude offers domain analysis, meaning search data about a whole website domain. According to its marketplace listing, this analysis provides traffic estimates, domain authority, ranking keywords (both organic and paid), top pages, top countries and estimated traffic value. The plugin's tool list includes `domain_overview`, `domain_keywords`, `domain_top_pages` and `domain_top_countries`.